The Building Effective Agents Cookbook includes two Jupyter notebooks whose titles name multi-agent topics. One is `async_multi_agent_orchestration.ipynb`, titled Async Multi-Agent Orchestration. The other is `latency_multi_agent.ipynb`, titled Multi-Agent Teams Under Latency Pressure and Budgets. Both are linked from the README of `patterns/agents` in the `anthropics/claude-cookbooks` repository on GitHub.